The Claude Approvals GitHub App lets Claude approve pull requests that `claude[bot]` opened, once it is installed and linked. After that setup, rerun the **Claude Approvals** check on an open pull request from `claude[bot]`. Don't change the source of the required check in GitHub: the Claude GitHub App, at github.com/apps/claude, continues to report the check even with the second app in place.